The Case bucket and the safety data bucket of a workspace in Enterprise Frontier Safeguards (beta) shouldn't be changed or removed while the workspace has open Safety Cases. A Safety Case is Anthropic's request that your team investigate a set of messages. Respond to each open one, wait until they close, and then change or remove the bucket. If the bucket is changed or removed first, Anthropic might not read your response file.